A tabletop campaign generator routes requests among several models: `claude-opus-5-6` for long storylines, `claude-sonnet-5-6` for scenes and `claude-haiku-4-5-20251001` for quick names. Its developer is building a lookup table of which models need code for replies that get stopped partway.

The table is unnecessary. Streaming refusals, in which a safety classifier halts a response as it streams, apply to all models wherever they are listed. That holds for the Messages API, where they are Available, and for Managed Agents, where they are in beta on the Claude API and Claude Platform on AWS.

One shared handler can sit behind every route. For a Messages API stream, it checks for `stop_reason` `"refusal"`, discards the partial text and removes the declined turn from the history. What does vary by model is fallback: Claude Haiku 5.5 has no server-side fallback, and client-side fallback retries only some of its streamed refusals.